**Re-arming after a cma-dispatcher restart leaves the old nonce Secret**

A re-arm after a restart of Anthropic's `cma-dispatcher` leaves the Sandbox's earlier nonce Secret in place. This applies to the direct path (`-claim-mode direct`), where a Secret holds the nonce that a CMA session's pod presents as its identity. The dispatcher cannot delete Secrets, so every such re-arm leaves the previous one behind, and it stays until the Sandbox itself is deleted.